**The "Azure AI Foundry" error for `fallbacks`**

Sending the `fallbacks` parameter to Claude on Microsoft Foundry produces a 400 `invalid_request_error` with this message:

```text
The `fallbacks` parameter is not supported for Azure AI Foundry requests.
```

"Azure AI Foundry" here is another name for Microsoft Foundry. The parameter requests server-side fallback, the beta that retries refused requests on another model, and that platform doesn't offer it. Switch to client-side fallback or your own retry.